August 2025 and January 2026 both appear in the specifications of Claude Sonnet 4.6, and they mean different things. The later date, January 2026, is the training data cutoff. The earlier one marks how far the knowledge of Claude Sonnet 4.6 is at its most extensive and reliable, and Anthropic calls this August 2025 date the reliable knowledge cutoff.